What exactly has to be handed over? A freelancer is wiring Claude to a pottery studio's private kiln-booking tools and has decided to provide the secrets by hand instead of setting up identity federation.

That choice is manual authentication for an MCP tunnel on Claude Platform, the research preview that connects a workspace to private Model Context Protocol (MCP) servers. The tunnel stack, meaning cloudflared and Anthropic's proxy inside the studio's network, runs on static credentials that the freelancer supplies. There are two:

1. The tunnel token, taken from the Claude Console.
2. A server certificate, signed by a certificate authority (CA) that the freelancer registers in the Claude Console.

The CA registration cannot be skipped, since Anthropic does not connect to a tunnel before it. Programmatic access through Workload Identity Federation remains the recommended option where its requirements can be met.